Members of a fitness app watch a twelve-week training plan appear as Claude writes it. The Go backend uses `client.Messages.NewStreaming()`, and the developer has two worries: that long plans get cut off at 10 minutes, and that a stalled one hangs forever.

Neither happens by default. The Anthropic Go SDK's 10-minute limits, one for non-streaming Messages attempts and one for response headers, don't cap the total length of a stream. What ends a stalled stream is the idle limit: once started, a stream fails after 5 minutes with no data. `option.WithStreamIdleTimeout()` changes that on the client or the request, and `0` means no limit.

```go
client := anthropic.NewClient(
	option.WithStreamIdleTimeout(0), // no idle limit
)
```

For a ceiling on the entire streaming call, the app passes a context that has a timeout, created with `context.WithTimeout`.